**All day at the desk, but not in the nightly script**

Ingrid runs a development server in the background through Claude Code in the VS Code extension, and it stays up all afternoon. She then writes a nightly script that uses a `-p` run of Claude Code, with nobody watching, and a long background command gets stopped before it finishes.

The difference comes from the kind of session. Background commands in a local Claude Code session that a person works in, whether from a terminal, the desktop app or the VS Code extension, have no time limit. In a session that runs unattended, such as a `-p` run or a cloud session, Claude Code stops a background command at its time limit.

For a command that must run as long as her afternoon server does, Ingrid should use a local session that she works in.